**Q: Heap snapshots from Claude Code used to include the message text, which is how I'd find what was bloating memory. Now mine have none. Did I break something?**

No, the behavior depends on the version. On Claude Code v2.1.359 or later, the snapshot that `/heapdump` writes omits message text. To see the text that's using the memory, first make sure Remote Control is off, then run this in a terminal session:

```
/heapdump --with-text
```

Adding `--with-text` means the `.heapsnapshot` file contains your full conversation and your credentials, as snapshots from earlier versions do. Don't share that file or attach it to a public issue. Even without the flag, the snapshot includes names from your data, such as file names.